**How the Claude status page measures uptime**

Uptime is a figure that describes how reliably a service worked over a period. One way to produce it starts from posted incidents. Another starts from the outcome of requests themselves. On December 11, 2026, Anthropic announced that it was rolling out the second approach on the Claude status page, where uptime is now calculated from the share of requests that succeed in each five-minute window, instead of from posted incidents.

A measure built on requests needs a rule for which outcomes count as failures. Anthropic sorts errors into two groups. Server errors count as failures, and the 529 error is included among them. Client errors, meaning responses with a status code in the 4xx range, are excluded from the calculation, and that exclusion covers the 429 error. A 529 response therefore lowers the share of successful requests in its window, while a 429 response is left out.

The request-based figure is also broken down by service. The Claude status page reports it separately for each Claude API model class, for claude.ai, and for Claude Code. A model class is a grouping such as Opus-class or Fable-class. The image that accompanied Anthropic's announcement showed the status page for a range of November 11 to December 11, with Opus-class at 99.97% and Fable-class at 99.8% with two amber days. Two model classes can thus show different uptime over the same dates.